A research assistant built on the Claude API can search the web without its developer writing any search code. The request enables the capability, Anthropic runs the code, and the application has no `tool_result` block to assemble for that call. Fetching pages, executing code and searching tools work the same way. These four capabilities are `web_search`, `web_fetch`, `code_execution` and `tool_search`, together called server-executed tools.